Fundamental ratios (80+), macro and fixed income indicators (50+), technical indicators (30+), and risk and performance metrics (20+) are the four counted groups that one Claude marketplace listing says its plugin provides to AI assistants. Alongside them, the same listing names analyst estimates, historical prices and financial statements. The plugin that claims this coverage is Finance Toolkit, and fundamental ratios have the highest stated count of the four groups.